To let Claude run the tools of a Model Context Protocol (MCP) server from TypeScript, ask a connected MCP client for its tools, then give them to the Anthropic TypeScript SDK's beta tool runner, which routes model inputs to tools and returns their results to the model. The conversion between the two is done by `mcpTools` from `@anthropic-ai/sdk/helpers/beta/mcp`, and it takes the client as its second argument.

```typescript
const anthropic = new Anthropic();
const { tools } = await mcpClient.listTools();

const finalMessage = await anthropic.beta.messages.toolRunner({
  model: "claude-opus-5-6",
  max_tokens: 1024,
  messages: [{ role: "user", content: "Use the available tools" }],
  tools: mcpTools(tools, mcpClient)
});
console.log(finalMessage.content);
```